A friendly customer of a greenhouse climate-report service was sent the new "pay through your own account" link, but she can't complete the connection. The developer registered the app that morning and has changed nothing since.

Every new OAuth app for Linked billing starts in testing. Linked billing is the Claude API beta feature in which a customer's own Claude organization pays for the Claude usage in a product. While an app is in testing rather than live, only the people on its **Test users** list can link it.

For a trial run, the grower has to be on that **Test users** list. To let all greenhouse customers link, the developer publishes the app, since the restriction lasts until the app is live.